Calls to a second model through one Claude Code feature will count toward a plan's usage limits or be billed, depending on the plan and on which model acts as advisor. Anthropic stated this on December 21, 2026, in a changelog entry that also said users can, for the time being, re-enable the feature with an environment variable after it turns off on January 5, 2027. That feature is the experimental advisor.